A veteran beekeepers' co-op has run its hive-records agent for a long while and now wants a replay viewer for past sessions. In the earliest ones each step shows whether it went ahead or waited, but the badge for the governing rule reads "unknown".

Those Claude Managed Agents tool-use events were recorded before the `evaluation` field, which names the permission policy, existed. For them the policy follows from the top-level `evaluated_permission`: read `"allow"` as `always_allow` and `"ask"` as `always_ask`.

```python
OLD_EVENT_POLICY = {"allow": "always_allow", "ask": "always_ask"}

def policy_badge(event):  # event: a tool-use event as a dict
    if "evaluation" in event:
        return event["evaluation"]["type"]
    return OLD_EVENT_POLICY.get(event.get("evaluated_permission"))
```

This Python helper deliberately maps nothing for `"deny"`. A denial without `evaluation` also arises when the agent names a tool not enabled in the session, and no policy was evaluated there.